**I'm comparing Office agent traces from our Vertex AI deployment with a partner team's Claude Enterprise traces. Are we getting a watered-down version of the prompts and tool calls?**

The core audit payload is the same in both. On a direct provider deployment (Amazon Bedrock, Google Vertex AI or a gateway), your custom OpenTelemetry collector receives prompts, tool inputs and outputs, and document URLs exactly as a Claude.ai Enterprise (OAuth) organization would. What you won't see is user identity, MCP metadata or file upload spans. A direct provider deployment has no Claude.ai account context, so any attribute that would come from the Claude.ai user profile or organization profile, such as `user.email` or `organization.id`, is missing from your spans.